Code that checks for `session.status_idle` detects an idle session on the Claude Managed Agents event stream (beta), but the same comparison copied into a webhook handler would not match the webhook's name for it. There the string is `session.status_idled`. The mismatch exists because webhook event types are their own catalog, distinct from stream event types, with some names spelled differently.